`guide.ipynb`, the main tutorial notebook of the classification guide in Anthropic's claude-cookbooks repository, used Claude Haiku with default sampling settings. The Promptfoo configuration checked in for the guide's evaluation is set up differently. It is the recorded temperature sweep on the model `claude-haiku-4-5`, meaning a comparison across values of the `temperature` sampling parameter rather than a run at default settings.